A date picker in a veterinary-clinic software dashboard lets finance staff choose any start and end for their Claude spend chart. That freedom suited the legacy Usage and Cost API, which accepted any date range and paged forward bucket by bucket.

The picker needs limits now that the backend calls the Usage and Cost Analytics API (beta). `starting_at` must fall on or after January 1, 2026, and it must also be within the last 456 days, so dates that fail either test should be disabled. One request spans 31 days at most.

Staff can still pick a six-month view if the backend splits it into several requests, for example one per calendar month. Because `starting_at` is inclusive and `ending_at` is exclusive, each request can begin at the previous one's `ending_at` without overlap. With `time_bucket_width=1m`, the maximum span drops to 24 hours.